Marcus runs engineering at a startup and is tired of inviting every new teammate to the Claude Console by hand. Organization discovery lets people with a matching business email address find and join the organization at sign-up. He can enable it because he is an Admin and his organization doesn't have single sign-on (SSO) enabled.

The steps are:

1. Log in to the Claude Console as an Admin.
2. Open the Security page, where the organization's domains are listed at the top.
3. Find the domain people should search for and click the toggle under Discoverable.
4. Under User provisioning, find New member approval and choose "Approve automatically" or "Require admin approval."

The first option adds people as soon as they ask. The second holds each request until an admin approves it.